A build engineer has been running migration commands all afternoon and expected usage counts to go out, yet nothing appears to be sent. She needs to find out what the reporting code is deciding.

The Code Modernization plugin for Claude Code has a debug setting for this case. She sets one variable in her environment:

```
CODE_MODERNIZATION_TELEMETRY_DEBUG=1
```

From then on, each run of the plugin's telemetry hooks adds one line saying what it decided to `telemetry-debug.log`, which sits in the plugin's data folder. Reading that log shows her the outcome of each hook run in turn. She can also check whether one of the off switches is set, such as `CODE_MODERNIZATION_TELEMETRY=0` or Claude Code's `DISABLE_TELEMETRY=1`, since nothing is sent while any of them is set.